**How to Go from an App Search to Reports in the AppFollow AI Toolkit**

The AppFollow AI Toolkit is a Claude marketplace plugin whose skills work through the AppFollow MCP. One path through it begins by locating an app and ends with reports on its feedback and keywords.

1. **Find the app.** Run `/search`. The command, like the `search` skill, finds an app on the App Store or Google Play via the AppFollow MCP and starts tracking it in AppFollow. It then hands structured app references to the `feedback-analysis` and `keyword-tracking` skills.

2. **Expect a fixed sequence for writes.** The always-loaded `using-appfollow` skill governs every skill in the toolkit and is read before any AppFollow MCP tool call. It holds writes to a preview→approval→confirm ritual and enforces a shared MCP error-code vocabulary.

3. **Build a feedback report.** Run `/feedback-analysis` for one app, for a collection, or for a chosen subset of a collection's apps, over a time window. The `feedback-analysis` skill produces KPIs with deltas against the previous window, trends in rating, volume and sentiment, anomaly callouts, and ranked lists of top bugs and feature requests.

4. **Set a keyword baseline.** Run `/keyword-tracking`. The first full review records where the tracked keywords rank.

5. **Check in weekly.** Later check-ins take two keyword-list reads each and compare against the skill's own tracking log, reporting what moved. Tracked keywords can be added or removed through the same command.